**Generation time counts against a cached Claude prefix**

While Claude is still producing a response, the clock on the cached prefix is already running, having started when the request that wrote or read the entry began. A reply that takes 90 seconds therefore leaves three and a half minutes of a 5-minute lifetime for the next request. Workloads on the Claude API whose outputs run long, so that the following call might begin only after the lifetime has elapsed, should use the 1-hour cache TTL offered by prompt caching.